**Just got tracing working for Claude Code, which is great, but the prompt on my spans says `<REDACTED>` and I can't see what the tools were doing. Did I break something?**

Nothing is broken. Spans from Claude Code's beta OpenTelemetry tracing redact three kinds of content by default: the text of user prompts, tool input details, and tool content. You opt in to them with these environment variables:

```bash
export OTEL_LOG_USER_PROMPTS=1   # user prompt text
export OTEL_LOG_TOOL_DETAILS=1   # tool input details
export OTEL_LOG_TOOL_CONTENT=1   # tool content
```

With those set, the content is included in the exported spans. The `user_prompt` attribute on the `claude_code.interaction` span, for example, holds `<REDACTED>` until `OTEL_LOG_USER_PROMPTS` is set.